**Code review: a Managed Agents GitHub session that lacks its MCP credential (Python SDK)**

The submitted change starts a Claude Managed Agents session for an agent that should edit a repository and open a pull request through the GitHub MCP server:

```python
session = client.beta.sessions.create(
    agent=agent.id,
    environment_id=env_id,
    resources=[{
        "type": "github_repository",
        "url": "https://github.com/owner/repo",
        "authorization_token": os.environ["GITHUB_TOKEN"],
        "checkout": {"type": "branch", "name": "main"},
    }],
)
```

**Comment 1: the repository mount is correct.** The `resources` entry has the right `type`, a repository `url`, a token taken from the environment and a `checkout` on the `main` branch.

**Comment 2: `vault_ids` is missing.** The author assumed that `authorization_token` covers everything GitHub-related. It is the repository clone token and does not authenticate MCP calls. The GitHub MCP OAuth credential is a second credential, stored in a vault and attached when the session is created. The MCP `create_pull_request` tool authenticates through that vault, while `git push` authenticates with the clone token.

**Comment 3: keep the fix on the session.** The workflow has two steps with separate jobs. `client.beta.agents.create(...)` declares the GitHub MCP server and the tools without authentication. `client.beta.sessions.create(...)` is where the vault is attached and the repository mounted, so the agent definition needs no credential added.

The requested revision adds one argument, where `vault_id` names the vault with the OAuth credential:

```python
session = client.beta.sessions.create(
    agent=agent.id,
    environment_id=env_id,
    vault_ids=[vault_id],
    resources=[{
        "type": "github_repository",
        "url": "https://github.com/owner/repo",
        "authorization_token": os.environ["GITHUB_TOKEN"],
        "checkout": {"type": "branch", "name": "main"},
    }],
)
```